**Briefing: The Five Sections of the Trade Study Decision Memo**

*Subject:* the decision memo written by the trade-study-report skill in Claude for Manufacturing, a plugin that its README describes as a reference implementation, not actively maintained or monitored and provided as is.

*Purpose.* The memo is the document that people read in the review and that gets defended afterward. It has five sections.

1. **Recommendation.** The chosen option appears in the first line, stated plainly.
2. **Reasoning.** The memo explains why that option was chosen. The explanation rests on the scored comparison of the options and is not restated from scratch.
3. **Sensitivity finding.** The memo reports whether the result is stable or fragile, and for a fragile result it gives the weighting at which the outcome flips. This finding is always present and follows the skill's `sensitivity-analysis.md` reference.
4. **Ruled-out options.** Each option that was set aside is listed with its specific cause.
5. **Residual risks.** The memo records the risk that the recommended option still carries even after winning.

*What cannot be dropped.* The sensitivity finding belongs in every memo, including one whose result is stable. Residual risks are also mandatory. The skill's reasoning is that "Every design has open risk, including the winner." A memo that recommends an option without listing any risks reads as though the analysis found none, and the skill holds that no real trade study supports a claim that strong.